Background tasks in a VS Code chat can be stopped by a sign-in, and a notice then lists by name the ones that ended. This comes from Claude Code 2.1.336: when a user signs in to an Enterprise Admin Console organization, the extension's open chats restart, and running background tasks do not hold the restart up.